To exercise a Zoom Video SDK client from token request through cleanup, a developer first asks for a token, keeping the same `sessionName` pattern while giving a unique `userName`. The client then joins with that token, and the developer confirms the callback or event for join success. Local media is started next, with the participant state event verified. Finally the client leaves, and the cleanup callback or event is checked. These five steps, run on every platform, form the client-side smoke test in the Zoom plugin's Video SDK Token Contract Test Spec.